**Q: I heard Advantage Solutions publicly disclosed Claude's role in its shareholder letter. Is that right?**

That's correct. Anthropic's case study on Advantage Solutions reports that CEO Dave Peacock closed the company's first-ever shareholder letter with a public AI diligence statement on Claude's role in refining it. The letter is one example of how Claude Cowork has become part of the way Advantage communicates. Claude Cowork is the Anthropic product that gives Claude access to local files and lets it complete tasks autonomously, with agentic capabilities for non-technical knowledge work. The case study describes Claude's part in the letter as refining it.